Not every team wants the Claude API or an SDK middleware to choose what happens after a model declines a request. Application code can take charge by checking for the refusal itself and, on finding one, resending the request to a different model. Claude Platform calls this approach "your own retry." If the original request set `speed: "fast"` for fast mode, delete `speed` to retry at standard speed, and keep it only where you have fast mode on the second model, with any beta that it needs.